A physics homework helper gives Claude a limit sized for a three-paragraph explanation. Easy questions come back complete, but hard ones stop mid-sentence, and the Claude API response shows this:

```json
"stop_reason": "max_tokens"
```

That stop reason means that thinking and text together reached the `max_tokens` limit. Claude's reasoning counts against the same limit as the answer, so a value that fits an answer alone is often too small once Claude thinks about a hard request.

Which fix applies depends on whether the reasoning was needed. For a multi-step mechanics problem that did need it, the developer raises `max_tokens` to leave room for both parts. For a request that didn't need much reasoning, such as defining a unit, the developer lowers effort, leaving more of the limit for the answer.